**Which scope updates E911 digital signage in Zoom Rooms**

Updating E911 digital signage takes a granular OAuth scope with a plural resource name, `room_controls`, at either the `admin` or the `master` level. Operating a room through the endpoint Use Zoom Room controls takes the singular `room_control`, even though that endpoint's own name says "controls".

```text
zoom_rooms:update:room_controls:master   (Update E911 digital signage)
zoom_rooms:update:room_control:master    (Use Zoom Room controls)
```

Swapping `:master` for `:admin` gives the other listed variant of each. Both pairings are found in `granular-scopes.md`, the OAuth reference in the Zoom plugin of Anthropic's knowledge-work-plugins repository.